Every morning Henrik copies case IDs from raw Claude API output into a spreadsheet. He would like a short Go program that prints the cases and opens one in full when he passes its ID on the command line.

The Anthropic Go SDK (anthropic-sdk-go) exposes compliance review cases in beta under `client.Beta.Compliance.Review.Cases`. `List` calls GET /v1/compliance/review/cases and returns `*pagination.PageCursor[anthropic.BetaComplianceReviewCase]`, a cursor page of cases. `Get` takes the case ID as a string, calls GET /v1/compliance/review/cases/{case_id} and returns a single `*anthropic.BetaComplianceReviewCase`. Each method needs its own params struct and returns an error as its second value.

```go
// client is an existing SDK client
page, err := client.Beta.Compliance.Review.Cases.List(ctx, anthropic.BetaComplianceReviewCaseListParams{})
reviewCase, err := client.Beta.Compliance.Review.Cases.Get(ctx, caseID, anthropic.BetaComplianceReviewCaseGetParams{})
```